Priya split a large payments refactor into three branches, each built on top of the one before, and each has its own open pull request. Reviewing them one at a time means three separate runs, and she has to sort out which comment belongs where.

Claude Code, Anthropic's agentic coding tool, added an option for this in version 2.1.352. From the top branch she can run:

```
/code-review --stack
```

That single run reviews her branch together with the branches it is stacked on, and the findings come back grouped by branch. If she wants the findings posted, she adds `--comment`:

```
/code-review --stack --comment
```

With `--comment`, each finding goes to the pull request of the branch it belongs to, so a problem in the bottom branch is reported on the bottom branch's pull request.